In-flight model requests are not cut off on a self-hosted Claude Managed Agents server when a session's spending limit is hit. Each running agent of a dynamic workflow run (beta) completes the request it has in progress, so the total can reach several times a small limit. That limit is the session budget, and this behavior is why it is not a hard cap. Reducing how many agents work simultaneously shrinks the excess.